A `404` from the Claude Tag API that carries no error code doesn't always mean that the bundle or credential is missing. Start by confirming the IDs you sent, such as the bundle ID in the URL. If every call fails the same way, even a plain `GET /bundles` that contains no ID, look at the headers. This API, which manages the bundles that give Claude access in Slack channels, is in beta for Claude Enterprise plans, and all of its endpoints return `404` unless the request includes the beta header:

```bash
-H "anthropic-beta: experimental-claude-tag-2026-10-21"
```